A `[DEFAULT]` marker in a privacy-legal configuration shows a setting that was filled with a sensible default because the user was not asked about it. Data processing agreement positions, timing for data subject access requests and thresholds for privacy impact assessments are among the settings marked this way. The user can replace the defaults by running `/privacy-legal:cold-start-interview --full` for the entire interview, or `/privacy-legal:cold-start-interview --redo <section>` for a single part. These markers come from the quick start path of the cold-start-interview skill in anthropics/claude-for-legal, which has Claude ask only about the regulatory footprint and Part 0 (role, practice setting, integrations).